Lyft's support agents changed how they work after the company adopted Claude for its AI assistant. Each agent now handles one customer at a time instead of juggling multiple chats, with room to understand the full context of an issue, think critically about solutions and anticipate what else the customer might need. According to Anthropic's case study, agents say they can see a real career path at Lyft.